Six platforms offered the model and four were listed for its faster output option. The four were the Claude API, Claude Models on Google Cloud (Anthropic managed), Claude Models on Google Cloud (Google managed), and Microsoft Foundry, where the option came as a separate deployment. The model itself ran on those four plus Amazon Bedrock (`bedrock-runtime`) and Claude Platform on AWS, neither of which appeared in the shorter list. This was the November 9, 2026 launch of Claude Fable 5.2 and its fast mode.